**How to start a tax-prep run in the small-business plugin**

Tax-prep is the skill in Anthropic's small-business plugin (repository anthropics/knowledge-work-plugins) that closes the books and then prepares tax materials for an accountant.

1. **Have a ledger ready.** The skill requires an accounting ledger: MYOB, NetSuite, QuickBooks, Xero or Zoho Books, whichever is connected. With none connected, it tells Claude to ask for a P&L (profit and loss) export and a payee-level payment export before starting. Gusto, PayPal and Stripe are used when connected, and CSV upload is used otherwise.

2. **Ask in plain words or type the command.** Listed triggers include "quarterly taxes," "estimated tax payment," "how much should I set aside," "1099s," "1099-NEC," "W-9s," "year-end tax prep" and "get my books ready for my accountant." Any phrasing that suggests a tax deadline is coming also counts, as does a question about net profit or year-to-date income that sounds like worry about a tax bill. If you say the period's books are already closed, the request routes directly to the `tax-season-organizer` skill instead.

3. **Set the arguments if you want to.** `--mode` accepts `quarterly`, `1099` or `both`, and `--year` defaults to the current year.

```
/tax-prep --mode quarterly
```

4. **Or let the date choose the mode.** Without `--mode`, October through January defaults to `both`, and every other month defaults to `quarterly`.

5. **Check the one-line confirmation.** When the mode was inferred, Step 0 has Claude state it in a single line so that you can redirect: "It's late January, so I'll prepare both the Q4 estimate and your 1099 list. Want something different?" The skill rules out a discovery interview at this point, because the owner already typed /tax-prep.